**Q: I'm adding a new Google Cloud setting to the Anthropic Terraform provider. A teammate says I also need to update a seeds file under tools. Is that right?**

Your teammate is right. Whenever you add a provider setting for AWS or Google Cloud, you should add an entry to `tools/tfcompat/seeds.json` in the anthropics/terraform-provider-anthropic repository. That file belongs to tfcompat, the breaking-change check that the `breaking-changes` CI job runs on every pull request. When you run the check locally from the repository root, the file is passed through the `-seeds` flag:

```sh
go run -C tools/tfcompat ./cmd/tfcompat -seeds "$PWD/tools/tfcompat/seeds.json" "$PWD/../base" "$PWD"
```

Here `../base` is a worktree of the branch your change targets.